**`cmek` types: `disabled` and `enabled`**

The `cmek` control (customer-managed encryption keys) in the Claude API's beta Google-managed project data controls, used for Claude on Google Cloud's Agent Platform, has one of two types. `disabled` means the control is off and has no keys. `enabled` means it is on with a key for at least one region. An enabled control includes `external_key_ids`, a map from region code to External Key ID (`ekey_...`) that leaves out regions with no key. It also includes `status`, a map from region code to status, in which a region your organization is not offered may have no entry.